Organizations with Legacy ZDR (Zero Data Retention) on Claude Platform on AWS, or on Claude Models on Google Cloud (Anthropic managed), reach Anthropic's ZDR offering with customer-owned storage by making a fresh workspace. The choice is made while that workspace is being created. The option to pick is labeled **Enterprise Frontier Safeguards**, which is the beta feature abbreviated EFS.